Two fitness-coaching startups have merged, and each brought its own account for calling Claude. The combined team wants to resume members' saved coaching chats from whichever account is convenient, while also upgrading from Claude Opus 4.8 to Claude Opus 5.6.

For organizations with several accounts, the migration rule is to keep each conversation in its original account, or in an account linked to it. A practical approach is to record the originating account with every saved chat and send each later Messages API request for that chat through the same account or a linked one.

The step applies when moving to `claude-opus-5-6` from Claude Opus 5.5, 5, 4.8, 4.7, 4.6, 4.5, 4.1, or Claude Sonnet 5, and only if more than one account is in use. Since these chats are also changing models, keep sending their full history.